Couples pay for a wedding-planning app that uses Claude to build seating charts and timelines. The founders already have extra safeguards on the organization where their staff work, and they assume the same protection can be switched on for the traffic from paying couples.

Enterprise Frontier Safeguards (EFS), in beta on Claude Platform, doesn't extend that way by default. It is for an organization's internal use only, unless Anthropic approves the company to offer EFS to its customers, so the founders need that approval first. Approval also brings a change to Access Transparency, the feature that records Anthropic personnel access to the data it covers. Different Access Transparency rules apply when EFS is offered to customers, and they apply only in the organization carrying the customers' traffic.